Claude Tag (beta), which places Claude in a Slack channel, was limited before September 24, 2026 to the connectors that an admin had attached to the channel. Connectors link Claude to outside tools such as GitHub or Google Drive. According to Anthropic, most organizations keep that admin-attached list short on purpose, because "they want access to follow the person, not the channel." The launch of personal connectors lifted this limit for requests that a person makes.